**`requiredMaximumVersion`**

`requiredMaximumVersion` is a Claude Code managed setting, meaning one that an organization deploys, and it names the newest version allowed to start. If the running version is newer, Claude Code exits at startup and tells the user to install an approved version through the organization's approved method. The key requires Claude Code v2.1.163 or later. This `managed-settings.json` blocks startup on versions above 2.1.345:

```json
{
  "requiredMaximumVersion": "2.1.345"
}
```